Two architects at a travel booking company are sketching an agent on a whiteboard and disagree about which Claude model should break a job into pieces and which should carry the pieces out. Anthropic's webinar on Claude Fable 5 and model orchestration patterns covers this under two names, the advisor strategy and the orchestrator strategy. The division of labor puts Fable or Opus in the planning seat, where the model plans and delegates. Sonnet and Haiku take the executing role. On their whiteboard, that means Fable or Opus at the top with handoffs running to Sonnet and Haiku. The webinar also treats timing as part of the lesson: it covers when Fable or Opus should plan and delegate while the other two execute.